# Worked example: reading one customer's Enterprise Frontier Safeguards record

A platform on Claude Platform offers Enterprise Frontier Safeguards (EFS) and has marked one customer, whose user profile is `uprof_011CZkZCu8hGbp5mYRQgUmz9`.

Marking moved the status to `pending`, and the platform's webhook endpoint received nothing. That transition is one of several that send no `user_profile.program_status_updated` event. The others are a decline of a profile without EFS approval, a profile's deletion, a change while the endpoint is unregistered or disabled, and a change whose final delivery retry fails. A scheduled check catches these.

Later, Anthropic approves the customer, and two events arrive with different top-level `id` values. A single change can generate several events, so both may describe the same approval. The platform retrieves the profile with `GET /v1/user_profiles/{id}` and finds this in `programs.efs`:

```json
{
  "status": "active",
  "features": {
    "data_retention_exemption": { "status": "active" },
    "cmek": { "status": "active" },
    "storage": { "status": "active" },
    "human_review_exemption": { "status": "active" }
  }
}
```

Each line grants something to the customer's traffic. With `data_retention_exemption`, it can use models that normally require data retention. `cmek` and `storage` cover an encryption key and a bucket, held by either the platform or the customer. `human_review_exemption` permits a workspace where Anthropic Human Review is turned off.

Retrieving the profile for the second event shows the same values, which is unremarkable because an event may come with no visible change. The platform ignores `programs.edc` throughout, since it reports Enterprise Data Controls, a program that platforms can't offer to customers.